An error complains about `tunnel.domain` and a Secret, yet the greenhouse-monitoring team has no Kubernetes cluster and finds neither name in its files. The team runs everything on one host with Docker Compose.

This mismatch is normal for an MCP tunnel in Claude Enterprise. On a Docker Compose install, the setup component's log uses the Helm chart's names, which translate as follows:

| Name in the log | Docker Compose equivalent |
| --- | --- |
| `tunnel.id` | `TUNNEL_ID` in `.env` |
| `tunnel.domain` | `TUNNEL_DOMAIN` in `.env` |
| A key of the `mcp-tunnel` Secret | A file in `data/` |

So a message about `tunnel.domain` points the team to `TUNNEL_DOMAIN` in `.env`, and a message about a Secret key points to a file in `data/`. After correcting the cause, they run setup again, unless the fix for that error names another step.